**`model` and `stop_reason` in a response to a `fallbacks` request**

The `model` field of a Claude Messages API response names the model that produced the message, which matters when the beta `fallbacks` parameter lets another model re-run a declined request. `stop_reason` gives the outcome: `"refusal"` on the final response means that the whole chain refused, because the fallback model can itself refuse. Both are read here from JSON stored in `response`:

```bash
echo "$response" | jq -r '.model'
echo "$response" | jq -r '.stop_reason'
```